A session that sits idle waiting for approval can go unnoticed if the notification about it never reaches you. Monitoring for Claude Managed Agents, which is in beta, therefore has two parts. One is a recurring check: list sessions on a schedule and inspect those that are idle, which covers missed deliveries. The other is a subscription to the Managed Agents webhooks that signal a session needs attention, with the signature verified on every delivery you receive.